**The ttl setting in prompt caching**

`"ttl": "1h"` is an addition to `cache_control` that keeps a prompt-cached prefix on the Claude API for an hour. Without it, the cached prefix (the stored part of the request up to the cache point) lasts five minutes, and each use renews it. The longer lifetime is meant for requests that arrive further apart. In Python, caching a tool list for an hour looks like this:

```python
TOOLS[-1]["cache_control"] = {"type": "ephemeral", "ttl": "1h"}
```

Writing a one-hour cache costs twice the normal input price.